**Which failure cases should my registration script handle?** *I'm writing the error branch for registering S3 buckets with EFS customer-owned storage.*

Plan for at least three, and keep a fallback branch, since these are examples rather than a complete list. They apply to the Admin API request that registers a bucket for customer-owned storage in Enterprise Frontier Safeguards (EFS, in beta):

- **Not approved:** your organization can make these requests, but Anthropic hasn't approved it for customer-owned storage. The response tells you to contact your Anthropic account team.
- **Not eligible:** `error.details.error_code` is `organization_not_eligible`, which means customer-owned storage isn't available to your organization.
- **Already registered:** Anthropic refuses a second registration of the same bucket. Find the existing record with `GET /v1/organizations/external_storage`.